Ingrid teaches a programming course with a browser-based tutor agent, and a breadcrumb above the chat shows students which folder the agent is working in. She currently scans shell commands for `cd` and keeps her own variable for the previous location.

The tutor uses the Claude Agent SDK for TypeScript, where a hook is a callback for a named event. The `CwdChanged` event covers a change of cwd, the current working directory. Its input type, `CwdChangedHookInput`, carries both ends of the move as required strings: `old_cwd` and `new_cwd`.

```typescript
function breadcrumb(input: CwdChangedHookInput) {
  return `${input.old_cwd} -> ${input.new_cwd}`;
}
```

With both values in one object, Ingrid can delete her stored variable along with the command parsing. In a handler that serves several events, `hook_event_name: "CwdChanged"` identifies this input.